A gardening-advice chatbot runs on Claude Platform on AWS, and its owner wants two colleagues to look over conversations that automated safety monitoring has flagged. She browses the managed IAM policies for one that fits the job.

The feature she needs is the Safety Cases API, which teams use to review flagged messages. Four IAM actions in the `aws-external-anthropic` namespace authorize it:

```text
RevealAccountComplianceReviewCases
RevealAccountComplianceReviewNotices
RevealAccountComplianceReviewItem
RespondToAccountComplianceReviewCase
```

Among the managed policies, `AnthropicFullAccess` is the only one that contains them. Her options are to attach that policy or to write her own statement that names the actions with `Resource: "*"`. Either way, these actions belong only with principals she trusts with every Safety Case and every flagged message in the organization.